A Java file that both refers to a beta flag and builds a request for the Claude API's beta messages endpoint needs imports from two prefixes of the Java SDK. Endpoint types, including `BetaStopReason` and the `BetaTool*` classes, come from `com.anthropic.models.beta.messages`. The flag constants come from the parent prefix `com.anthropic.models.beta`, under the name `AnthropicBeta`.

```java
import com.anthropic.models.beta.messages.*;   // beta-endpoint types
import com.anthropic.models.beta.AnthropicBeta; // beta-flag constants
```